The safe harbor rule, as given for the 2025 tax year in the calculation-assumptions reference of the tax-season-organizer skill in Anthropic's small-business plugin, sets the payment level that avoids underpayment penalties. Total estimated payments must be at least the lesser of two amounts. One is 100% of prior-year tax liability, or 110% if prior-year adjusted gross income (AGI) exceeded USD 150,000. The other is 90% of current-year tax liability. The reference warns that its figures are for 2025 and must be checked against the tax year being asked about.